**Do I have to type out every simulator service name for Claude Code's `allowMachLookup`, or are wildcards OK?**

Wildcards work in two forms. In `sandbox.network.allowMachLookup`, the array of XPC and Mach service names that the macOS sandbox may look up, a single trailing `*` matches a prefix, and `"*"` alone matches every service. This allows all services under the `com.apple.CoreSimulator.` prefix:

```json
{
  "sandbox": {
    "network": {
      "allowMachLookup": ["com.apple.CoreSimulator.*"]
    }
  }
}
```

A wider pattern means wider access. Sandboxed commands can reach outside the sandbox to each service you allow, and the sandbox doesn't confine what those services do for them. A bare `"*"` extends that reach to every service.